**Skills or MCP server: which one does the Dynatrace plugin use to reach my environment?**

The Dynatrace plugin for Claude Code uses the two together. Dynatrace Skills cover observability work, including DQL query patterns, log analysis and problem investigation. The Dynatrace MCP server is the part that provides live access to the Dynatrace platform. With the skills running alongside the MCP server, you can query your Dynatrace environment without leaving Claude Code, as the plugin's listing in the Claude marketplace describes it. The live platform access is what the listing attributes specifically to the MCP server.